# Readiness brief: extending an MCP tunnel to a cluster on a new network

A Claude Enterprise MCP tunnel can have more than one install of its tunnel stack. When you add a cluster on another network, prepare responses for errors in three places.

## During setup

If the log shows `maximum of 2 non-archived certificates`, both CA places are taken. With an Owner, revoke a certificate that no install uses, because revoking one in use makes that install's requests fail at once. Then add the cluster again if you removed the failed install, or run setup again if you kept it. A tool call through the tunnel confirms the result.

If setup answers `the CA that you supply is not usable` and a new CA is needed, look at the stated reason. A CA that can't issue a server certificate for the full 90 days calls for the procedure to replace your own CA, with no revocation at this point when it is the CA in use. For other reasons, add the new CA to the tunnel before supplying it.

## In the tunnel client's log

A new network can bring a new egress address. On `HTTP 403 Forbidden`, check every restriction you use: an Owner adds a missing address to the IP allowlist, and a forward proxy must permit WebSocket upgrades and list the tunnel's organization in any Tenant Restrictions list.

On `certificate signed by unknown authority`, work through the forward proxy setup from **Choose what the forward proxy inspects**, choosing the running stack case at **Continue the deployment**.

## In the proxy's log

For `refused inner TLS handshake`, compare the line's `tunnel_domain` with the tunnel's page in claude.ai, and correct the wrong tunnel domain or ID if they differ.